The break-even share is the fraction of paused turns at which the 1-hour prompt cache costs the same as the 5-minute cache. In Anthropic's 20-issue triage job, run in August and September 2026, it was about 3.3% on Claude Sonnet 5, 3.1% to 3.2% on Claude Opus 5.5, and about 3.1% on Claude Sonnet 5.5. Each figure is a median across sessions, computed from turn-by-turn context sizes. Individual sessions can differ: at 5% paused, the two settings tied on Claude Sonnet 5 because those pauses fell on small prefixes.